Even a plan to use Enterprise Frontier Safeguards (beta, Claude Platform) in a single workspace has effects across organizations. Say your Verification Portal profile links three eligible organizations and you accept the terms for one. Activity recording starts for that organization and for the other two, and a fourth organization linked afterward can get it too. The feature that turns on and does this recording is the Compliance API.